**I pasted our Claude for Government tenant UUID into the proxy allowlist in capitals and without any prefix. UUIDs are case-insensitive, so that should be OK?**

The missing prefix is fine, but the capitals are not. A Claude for Government tenant ID is `umb_` followed by a lowercase UUID with dashes, such as `umb_00000000-0000-4000-8000-000000000000`. In the `Anthropic-Allowed-Tenant-Ids` header used for tenant restrictions you may leave off `umb_`, but an uppercase or mixed-case UUID is rejected as invalid. A request whose list contains an invalid ID gets HTTP 400 with the error code `tenant_restriction_header_invalid`. Convert the UUID to lowercase and keep its dashes.